**Q: `ant` CLI, existing Managed Agents session. How do I send it a message?**

Use `ant beta:sessions:events send` in the preview `ant` CLI. Give it the session's ID with `--session-id` and the message as JSON with `--event`. The event's `type` is `user.message`, and its `content` is an array holding a block with `type` set to `text` and your words in the `text` field. The Code with Claude 2026 workshop "Agents that remember" sends this question to a session whose ID is stored in `$SES_B`:

```bash
ant beta:sessions:events send --session-id "$SES_B" \
  --event '{"type":"user.message","content":[{"type":"text","text":"What features did they announce at the CMA talk? Give me the go link for my notes."}]}'
```

To see the reply, the workshop streams the session's events with `ant beta:sessions:events stream`.